A cleanup tool written in Java at a regional airline is supposed to remove every stale key that Claude holds for Slack. The developer assumed that anything the tool can see, it can also delete.

Some entries are off limits. The Claude Tag API (beta, Claude Enterprise organizations only) can't update or delete read-only credentials in a Claude Tag Bundle, such as ones of a type that the API can't add. Each credential carries a flag for this, set to `true` when it is read-only:

- `read_only` in the API response
- `readOnly` in the Java and PHP SDKs
- `ReadOnly` in the C# and Go SDKs

The Java tool should check `readOnly` first and skip flagged entries. A person deletes those in claude.ai. Deleting a credential can't be undone.